**Best input for teaching outreach-composer my writing style?**

Your own sent mail. When no voice profile (the saved record of how you write) exists yet, the outreach-composer skill in Anthropic's Small Business plugin tells Claude to pull 15 to 30 of the owner's own sent messages to customers and prospects from Gmail or Microsoft 365. The skill calls this the best source by a wide margin. One check comes first: Claude is to confirm that the mailbox belongs to the owner, following `../../shared/tenant-scope.md`. The reason given is that another tenant's sent mail would teach the wrong voice.